No SDK is required to look up a Claude model's limits and features. From a shell, a single `curl` command returns JSON holding the model's `id` and `display_name`, its context window (`max_input_tokens`), its output limit (`max_tokens`) and its `capabilities`. The command targets the Models API path `/v1/models/` followed by a model ID, and supplies an API key and a version header. For Claude Opus 4.8:

```bash
curl https://api.anthropic.com/v1/models/claude-opus-4-8 -H "x-api-key: $ANTHROPIC_API_KEY" -H "anthropic-version: 2026-10-21"
```